Per-task billing decides whether a Zapier connection suits a business, in the view of Anthropic's Small Business plugin. Large historical data pulls, and any job where task charges accumulate, fit badly. On-demand lookups or actions, low-volume needs, and cases where the only other option is a fragile custom build fit well. So that the owner sees a cost estimate before the path is chosen, the plugin's build-connector skill has Claude consult `zapier.com/pricing.md`, which covers plan tiers and how tasks are billed.